Agent monitoring in the archived riv2025-long-horizon-coding-agent-demo uses four views: "Agent Builder" workflow runs, the issue's comments, commits on the `agent-runtime` branch, and CloudWatch logs. For logs, `aws logs filter-log-events` reads the group `/aws/bedrock-agentcore/runtimes/<runtime ID>`, where agent subprocess output is visible via OTEL in events containing `agent.entrypoint`.

```bash
gh run list --repo KBB99/riv2025-long-horizon-coding-agent-demo --workflow "Agent Builder" --limit 3
gh api repos/KBB99/riv2025-long-horizon-coding-agent-demo/issues/ISSUE_NUM/comments --jq '.[].body[:200]'
gh api "repos/KBB99/riv2025-long-horizon-coding-agent-demo/commits?sha=agent-runtime&per_page=5" \
  --jq '.[] | .sha[:8] + " " + .commit.author.date + " " + (.commit.message | split("\n")[0])'
```